**I'm using message threads on the Claude API and just got a refusal. Do I keep posting to that thread?**

Generally no: once a response in a message thread ends with `stop_reason: "refusal"`, start a new thread. If you use the thread helper in the SDK, it takes care of this for you. If you manage threads in your own code, add that step to your refusal handling.

The rule has an exception for a declined summary, the case where the refused call was the one writing a summary. Handle that situation separately from an ordinary refusal.